**15,000 tokens in Claude Code subagent definitions**

15,000 tokens is the threshold Claude Code applies to the descriptions of your subagents, added together and leaving out the built-in subagents. Going over it makes Claude Code show a warning. Detailed instructions belong in a subagent's system prompt, since that prompt is loaded only when the subagent runs. The part to shorten is each subagent's `description` field, the text Claude relies on when deciding whether to delegate a task.